Long horizons, seasonal products, promotions and shifting trends are the cases where the StockPilot workshop wants a demand forecast delegated. Stated precisely, a horizon over 14 days qualifies, as does `is_seasonal` equal to 1, as does `promo_next_month` equal to 1 or a promo mentioned in the task, as does a visible trend break in recent sales. A single match is sufficient. The workshop's `forecasting` skill labels this route Path B and has the agent spawn a forecaster subagent for it.